"Both are set to the middle level, so they should cost roughly the same," says a developer at a wedding-planning marketplace, choosing between Claude Opus 5.5 and Claude Fable 5.2 for a coding agent.

The same effort label on Claude Platform did not mean the same bill here. On Anthropic's internal agentic-coding benchmark, 370 repository tasks priced per attempt, Claude Opus 5.5 at `medium`, its default effort, cost under two thirds as much per attempt as Claude Fable 5.2 at `medium`.

The evidence behind the two sides differs. The Claude Opus 5.5 figure, $0.84 USD per attempt, comes from five attempts per task, while the Claude Fable 5.2 figure is a single run. `medium` is also not the default for Claude Fable 5.2, which uses `high` on the Messages API. Anthropic recommends deciding on cost per completed task.